**I administer Claude Code for our company. Is there a way to give everyone the same standing instructions without pushing a CLAUDE.md file to every machine?**

Use the `claudeMd` key in managed settings, the settings your organization deploys. It carries CLAUDE.md-style instructions as text, and Claude Code treats that text as organization-managed memory, so no separate file has to be deployed. The entry loads ahead of user and project CLAUDE.md files.

The key is unset by default, and its scope is managed settings only. Putting `claudeMd` in `~/.claude/settings.json`, `.claude/settings.json` or `.claude/settings.local.json` is outside its valid scope.